**Since customers would be the ones paying, my own company's billing arrangement with Anthropic shouldn't matter for Linked billing, should it?**

It does matter. To offer Linked billing, a beta feature of Claude Platform OAuth that lets customers pay for Claude usage in your product, your own organization has to pay Anthropic directly, either through prepaid credits or through invoiced billing. Look at your audience too. The feature suits a product whose users are, for the most part, already Claude Platform customers with a Claude organization of their own, since that organization is what they link to your OAuth app and what gets billed.